Two people on the same Claude plan can see different memory settings, because not every account has moved to the current version of memory from chats. Free, Pro, Max, Ultra, Team, and Enterprise plans all offer the improved version, yet a small number of users on them remain on the earlier one. Anthropic calls the improved version the new memory experience and the earlier one the legacy memory experience, and some import steps differ between them.